**The `managed-agents-2026-04-01` beta header**

`managed-agents-2026-04-01` is the beta header for memory stores in self-hosted sandboxes, part of Claude Managed Agents. The feature lets a session on a self-hosted environment attach memory stores, which your own worker downloads into the sandbox and syncs back. Its status is beta, and the platform on which it is offered is the Claude API.

```
managed-agents-2026-04-01
```